Reviewing a privilege log, an in-house lawyer at a software company finds that borderline documents were handled differently each time. He wants his team's own rules applied consistently. The litigation-legal plugin in Anthropic's claude-for-legal repository collects those rules during setup. On the in-house path, the `/cold-start-interview` skill captures three privilege conventions: how documents are marked; the default posture on subjective calls, which is mark and flag; and the review mechanic, which can be inline, queue or both. Those answers feed the `/privilege-log-review` skill, which applies the marking rules and the chosen review mechanic on every privilege-log pass. The plugin's README describes every output as a draft for attorney review, so he still reviews and decides.